The `jwks` field on an Anthropic federation issuer controls how the JSON Web Key Set (JWKS) is obtained. For Okta under Claude API Workload Identity Federation, it is set to discovery mode:

```json
"jwks": { "type": "discovery" }
```

With this value, Anthropic reads Okta's `.well-known/openid-configuration` discovery document, finds the `jwks_uri` advertised there, and fetches the JWKS from that address.